claude-haiku-4-5-20251001 and claude-haiku-5-5 can both deliver a tool's input to the client during generation, without server-side buffering. So can the Sonnet models claude-sonnet-4-6, claude-sonnet-5, claude-sonnet-5-5 and claude-sonnet-5-6, along with the Opus models claude-opus-4-5-20251101, claude-opus-4-6, claude-opus-4-7, claude-opus-4-8, claude-opus-5, claude-opus-5-5 and claude-opus-5-6. On the Claude API this capability is named fine-grained tool streaming, and the JSON it streams is not validated.